A customer of a shared analytics workspace asks why the assistant deleted her temp folder last week. The developer had been logging each shell command in Python, but the lines scrolled past in a terminal and are gone. Even the few he finds don't say whose request caused them.

Two changes fix the audit trail for Claude's bash tool (`bash_20250124`), in which the application runs the commands Claude requests. First, consider where records land with this setup:

```python
logging.basicConfig(level=logging.INFO, format="%(asctime)s %(message)s")
```

They go to `stderr` by default. To keep them, point them at a file or at your logging pipeline.

Second, include whatever ties each record to the request in your application. Two useful values are the end user and the `tool_use_id`, the identifier that links a `tool_result` to the `tool_use` block where Claude requested the command. With both, the developer can match a command to a person and a tool call.